**Is every failed call to our verdict server logged one by one? I figured Inference hooks would at least log the ones it blocks.**

No, only the ones it lets through in one mode. In Claude Enterprise Inference hooks, the Activity Feed records a request that got no verdict from your AI security server only when **Enforce verdicts** is on and **Mode** is **Allow the request**. Under **Block the request** or **Shadow mode**, failed requests aren't recorded individually.

Each such record gives a reason. A timeout appears as `endpoint_timeout`, any other problem calling your server as `endpoint_error`, and a failure on Anthropic's side as `internal_error`. Per-request records also stop while the circuit breaker, which halts checks after sustained server failures, is tripped.